**MCP connections in Claude Code 2.1.274**

Claude Code reaches outside tools through MCP (Model Context Protocol) servers. Version 2.1.274, released September 17, 2026, changed three parts of that connection: the client generation, the startup wait, and who can register an in-process server.

*Client and negotiation.* Installs on Bedrock, Vertex and Foundry, along with installs that have telemetry disabled, moved to the v2 MCP client by default. They also began using MCP 2026-07-28 negotiation with direct HTTP servers. Other installs already worked this way, so the release brought these four groups into line with the rest. Two opt-outs were given: `MCP_SDK_GENERATION=v1` or `MCP_PROTOCOL_NEGOTIATION=legacy`.

*Startup wait.* A server may still be connecting when the first turn of a non-interactive session is ready to start. The release added the `CLAUDE_CODE_MCP_STARTUP_WAIT_MS` environment variable to put a bound on that wait, and a value of `0` means the turn does not wait. Sessions run with `--input-format stream-json` got a separate improvement. Their first turn used to wait up to 2s for still-connecting servers whose tools are deferred by tool search. That wait was dropped, and those tools arrive on a later turn.

*In-process servers.* An MCP entry marked `"type": "sdk"` stands for an in-process server, and only an SDK host application can register one. From 2.1.274, such an entry was skipped with a warning wherever it appeared in `.mcp.json`, settings, plugins or agent files.

Running `claude --version` shows which version is installed.